**I administer Claude Code for my company. How do people turn Code Mode on, and can I block it for everyone?**

One variable covers both: `CLAUDE_CODE_EXPERIMENTAL_CODE_MODE`. With a value of `1`, Claude Code sessions start in Code Mode, which is experimental and has version and account requirements. A value of `0` keeps it off. Placed in managed settings, that `0` blocks Code Mode for the organization:

```json
{
  "env": {
    "CLAUDE_CODE_EXPERIMENTAL_CODE_MODE": "0"
  }
}
```

Location is significant, because the variable doesn't count in every settings file. If someone sets `1` and sees no change, check which file holds the value, whether they meet the requirements, and whether managed settings block the feature.